Turning provided context into accurate answers about a user's private codebase, and writing code that fits that context, were the strengths cited for Claude when Sourcegraph chose it as the default chat model in its AI coding assistant, Cody. The Claude 3 family, from Opus to Haiku, was said to provide "several great points along the frontier of speed and intelligence that power multiple Cody features." Both claims, quoted in Anthropic's Sourcegraph case study, came from Sourcegraph CTO Beyang Liu.